Although the output array is named `rgbBuffer`, the first byte of each pixel holds blue, not red, in the `ConvertYUV420ToRGB` example for the Zoom Video SDK on Windows. The partner-built Zoom plugin in anthropics/knowledge-work-plugins multiplies the pixel's Y-plane index by three to find its offset, then places blue at offset +0, green at +1 and red at +2. That three-bytes-per-pixel layout is BGR, described in the example as the Windows format.

```cpp
int rgbIndex = yIndex * 3;
rgbBuffer[rgbIndex + 0] = (unsigned char)B;
```